"Treat like installing software" is the security guideline for adopting Agent Skills, the bundles of instructions, scripts and other resources that extend Claude. In practice it means relying only on trusted sources, defined as Skills you created yourself or obtained from Anthropic. It also means being especially careful when a Skill is integrated into a production system with access to sensitive data or critical operations. If you must use a Skill from an untrusted or unknown source, exercise extreme caution and audit it thoroughly first.